Ravi moderates a large online gardening community and is helping test tools that let a language model read its chat history. He proposes asking how many people belong to the seed-swap channel, then realizes the number was different last week.

That question fails a stability rule in Anthropic's MCP Server Evaluation Guide, included in the mcp-builder skill. For evaluating an MCP server (a provider of tools for an LLM), questions must be designed so the answer does not change, which means they must not rely on dynamic "current state." The guide lists three examples of things not to count: the number of reactions to a post, the number of replies to a thread, and the number of members in a channel. Ravi's idea matches the third example, so he drops it and looks for a question whose answer will stay the same over time.